**Hooks in Claude Code**

Hooks are the Claude Code mechanism for running your own code at specific points in Claude's loop. The security-guidance plugin is built entirely on them, and developers can attach their own checks at the same lifecycle points. The plugin registers `SessionStart` to bootstrap its Python environment, `UserPromptSubmit` to capture a working-tree baseline, `PostToolUse` on `Edit`, `Write` and `NotebookEdit` for the per-edit pattern match, `Stop` for the end-of-turn diff review, and `PostToolUse` on `Bash`, filtered to `git commit` and `git push`, for the commit and push review.